Workspace geo can't be configured on two platforms. It is the Claude data residency setting for where data is stored at rest and where endpoint processing occurs. On Claude Platform on AWS, Claude Managed Agents sessions run with an effective workspace geo of `"us"`, currently the only one available. On Claude Models on Google Cloud (Anthropic managed), every workspace uses `"us"`, and the Claude Console omits the **Workspace geo** field.